**Scope and maintenance in the Claude for Financial Advisors security policy**

A security policy has to say which problems it covers and what a reporter can expect afterwards. The policy in Anthropic's GitHub repository anthropics/claude-for-financial-advisors answers the first question alongside a short description of how the plugin handles data.

Claude for Financial Advisors is a set of skills for Claude Cowork, written as plain instructions in Markdown and JSON. According to its security policy, the plugin holds no client data and runs no server. Data flows through third-party connectors, the links to tools that an advisor's firm already uses, and these are listed in the repository's README.md.

The policy's boundary is the repository itself. In scope are the skill definitions, the agent definitions and the connector definitions that the repository contains. Two kinds of vulnerability fall outside it: those in the third-party services and those in Claude itself. The policy directs both to their respective maintainers. A flaw in a connector definition stored in the repository is therefore covered, while a flaw in the outside service that the connector reaches is a matter for whoever maintains that service.

On the second question, the policy limits its commitments. It describes the repository as a reference implementation that is not actively monitored. A report made through HackerOne, the platform on which Anthropic's security program is managed, does reach Anthropic's security team. Fixes to this repository, however, are "best effort and not guaranteed."